Connecting Voila to a platform like Sorted, Peoplevox, Mintsoft, Veeqo or JD is covered by the third-party integrations documentation in a Claude marketplace plugin. A user working with Mintsoft, for instance, could try the listing's suggested prompt "Help me integrate Voila with Mintsoft". The plugin is Voila API, a guide to the API of the same name from The Despatch Company.